Cutting Claude off from an organization's Microsoft 365 data entirely takes one action: disable the connector in Claude organization settings. Removing only one capability, for example sending email, is done elsewhere, by revoking the matching permissions in the Microsoft Entra Admin Center. A person who wants to limit Claude within a particular chat can switch off individual tools there. All three controls apply to the Microsoft 365 connector with work or school accounts.